**Upgrading a classic project to the new projects experience**

The upgrade of a classic claude.ai project (one that bundles chats) to the new projects experience shifts where new work runs: it runs in the upgraded project, and that project has an ID of its own. Claude Enterprise integrations that set project tags through the beta Admin API address projects by ID, so they should plan for this move.